**Timeline: Steps 6 to 9 of Intake & Assessment**

The Prior Authorization Review skill (anthropics/healthcare repository) drafts payer recommendations on prior authorization requests for human review. By the end of Step 5b, its Intake & Assessment subskill has assessed medical necessity and written an audit justification document. Four steps remain.

**Step 6: Documentation Gap Check.** The coverage policy's documentation requirements are checked one by one against the extracted clinical data. Anything not found is logged as a gap that records the document (`what`), whether it is critical (`critical`) and the wording of a specific request for it (`request`).

**Step 7: Code Alignment Check.** The submitted ICD-10 diagnosis codes are compared with the policy's list, read from `lcd_details['covered_icd10_codes']`. Covered codes come from `set(submitted_codes) & set(policy_covered_codes)`, and non-covered codes come from `set(submitted_codes) - set(policy_covered_codes)`.

**Step 8: Create Assessment Waypoint.** The results are saved to `waypoints/assessment.json`. The file opens with a `request_id`, a `created` ISO datetime and a `status` of "assessment_complete", followed by `request`, `clinical`, `policy`, `criteria_evaluation` and `recommendation`. Member, service and provider details sit inside `request`.

**Step 9: Display Subskill Complete Summary.** The skill tells Claude to present a concise wrap-up covering the request ID, member name and date of birth, service, policy match, criteria met, overall confidence, the recommendation with a brief rationale, and the files created. Claude then asks whether to proceed to Subskill 2 (Y/N). A Y returns control to the orchestrator, which runs Subskill 2. An N saves state and exits.